If an Agent Skill is missing from Claude API list responses after migrating off `skills-2025-10-02`, and fetching it yields a 400 error, it may have no versions left. The beta allowed deleting a Skill's only version, which left an empty Skill behind. There are two ways forward: delete the empty Skill, which still works, or upload a version, which brings it back into lists and ends the error from `GET /v1/skills/{skill_id}`.